# Which artifact update type answers my question? (Claude Compliance API)

Artifact settings have similar names in the Claude Compliance API. Each change appears as an entry in the `updates` array of a `ClaudeOrganizationSettingsUpdated` activity from `GET /v1/compliance/activities`, identified by its `type`. Start from the question and pick the matching type.

| Question | Update type |
|---|---|
| Did the artifact organization-wide sharing setting change? | `artifact_organization_wide_sharing_enabled` |
| Can people outside the organization be invited to an artifact by email? | `artifact_outside_organization_invites_enabled` |
| Can members browse public artifacts and their creators in Explore? | `artifact_public_browsing_enabled` |
| Can members browse a list of artifacts shared across the organization? | `artifact_shared_browsing_enabled` |
| Are artifacts shared across the organization listed by default? | `artifact_listed_by_default_enabled` |
| From what time are they listed by default? | `artifact_listed_by_default_since` |
| Do members see achievements and rankings? | `artifact_badges_enabled` |
| Does each member get artifact recommendations? | `artifact_personalized_recommendations_enabled` |

Three pairs cause most mix-ups. The two browsing types differ in what is browsed: Explore with its public artifacts and creators in one case, the organization's own shared artifacts in the other. The two sharing types differ in audience, since one is about the organization as a whole and the other is about emailed invitations to outsiders. The two listing types split a switch from its start time. The `_enabled` type is a boolean, while the `_since` type records the time from which listing by default applies.

One name does not match its label. The setting that admins know as Achievements is logged as `artifact_badges_enabled`, and it shows achievements and rankings for artifacts shared across the organization. Recommendations also draw on artifacts shared across the organization.

Every type in the table except `artifact_listed_by_default_since` has boolean or null values.